**A first exact-term index in Python**

Sofia has a long annual report loaded as a Python string and wants to find the sections that mention a particular incident number. Her current script loops through the text looking for the string and has no way to rank what it finds.

A BM25 (Best Match 25) search fits, because this lexical search algorithm prioritizes sections that contain the specific search terms, especially rare ones like incident IDs. The Claude Academy course "Building with the Claude API" sets up a basic version in Python in three moves: chunk the text by section, add each chunk to a BM25 store, and search the store.

```python
chunks = chunk_by_section(text)

store = BM25Index()
for chunk in chunks:
    store.add_document({"content": chunk})

results = store.search("What happened with INC-2023-Q4-011?", 3)
```

Each chunk goes into `add_document` as a dictionary under the key `"content"`.